**I've got Anthropic's key downloaded and verified. How do I tell apt where to find Claude Desktop?**

Register Anthropic's apt repository for the Claude desktop app on Linux (beta) with one command:

```bash
echo "deb [arch=amd64,arm64 signed-by=/usr/share/keyrings/claude-desktop-archive-keyring.asc] https://downloads.claude.ai/claude-desktop/apt/stable stable main" | sudo tee /etc/apt/sources.list.d/claude-desktop.list
```

It writes a `deb` entry into `/etc/apt/sources.list.d/claude-desktop.list`. The entry lists the `amd64` and `arm64` architectures, points to `https://downloads.claude.ai/claude-desktop/apt/stable` with `stable main`, and uses `signed-by` to name the signing key at `/usr/share/keyrings/claude-desktop-archive-keyring.asc`, which is the key file you downloaded and verified. Once the repository is registered, the next steps are `sudo apt update` and `sudo apt install claude-desktop`.